**Need model IDs for an allowlist: async compaction**

*Building a config check. Exact IDs, please.*

Eighteen models support background (async) compaction, in beta under `compact-2026-09-04`:

- Opus: `claude-opus-5-6`, `claude-opus-5-5`, `claude-opus-5`, `claude-opus-4-8`, `claude-opus-4-7`, `claude-opus-4-6`
- Sonnet: `claude-sonnet-5-6`, `claude-sonnet-5-5`, `claude-sonnet-5`, `claude-sonnet-4-6`
- Haiku: `claude-haiku-5-5`
- Fable: `claude-fable-5-2`, `claude-fable-5-1`, `claude-fable-5`
- Mythos: `claude-mythos-5-2`, `claude-mythos-5-1`, `claude-mythos-5`, `claude-mythos-preview`

All eighteen are offered on the Claude API's Messages API. Key your allowlist by platform, since coverage differs: Amazon Bedrock, for instance, lists Claude Opus 5.5 but not Claude Opus 5.6, while Amazon Bedrock `bedrock-runtime` lists both.